A product designer, Felix, is about to write "a dashboard showing tasks" and move on, trusting the coding agent to fill in the rest. `BUILD_PLAN_TEMPLATE.md`, in the archived repository anthropics/riv2025-long-horizon-coding-agent-demo, warns against that. Its `pages_and_interfaces` part says that the demo's agent builds exactly what is described, and adds: "Vague descriptions produce vague UIs."

Every page or view in the application should be described. For each one, the template asks for the layout structure (header, sidebar, main content areas), the components and their behavior, and the user interactions (click, drag, keyboard shortcuts). It also asks for three states: empty, loading and error. Felix's dashboard entry would then say what appears when there are no tasks yet, while tasks are loading, and when loading fails.